`anthropic_version`, written with an underscore, is the JSON body field that carries the API version in the Claude Messages API example for Google Cloud (Google managed). Its value is `"2026-10-21"`. That request sends no `anthropic-version` HTTP header; the body field takes its place, next to `max_tokens` and `messages`.

```json
{
  "anthropic_version": "2026-10-21",
  "max_tokens": 1024,
  "messages": [{"content": "Hello, world", "role": "user"}]
}
```